# Four ways to fill an agent's `skills` list in `ant apply`

An agent declared for `ant apply` (the `ant` CLI command, version 1.30.0 or later, that creates and updates Claude API resources from files) can draw its skills from several places. The form of each entry decides how it is resolved.

```markdown agents/reviewer.md
---
name: Code reviewer
model: claude-opus-5-6
skills:
  - ../skills/*
  - skill_...   # replace with a full skill ID
  - {type: anthropic, skill_id: xlsx}
  - https://github.com/<owner>/<repo>/tree/<branch>/<dir>
---

You review pull requests for correctness, security, and readability.
```

**Paths and globs.** A relative path such as `../skills/pr-summary` names a skill directory in the project. The glob `../skills/*` picks up every skill it matches and passes over other matches, such as a README. If a path or glob matches nothing at all, the command reports an error. Skill and agent references are pinned to the version that was just applied, so a change to a `SKILL.md` reaches every agent that lists the skill in that same run.

**IDs.** A skill that exists in the API but has no file in the project is referenced by its `skill_...` ID. The same holds for an unmanaged agent and its `agent_...` ID.

**Literal values.** Anything else, such as the `{type: anthropic, skill_id: xlsx}` object above, goes to the API exactly as written.

**GitHub URLs.** A URL in the `tree/<branch>/<dir>` form names a directory in a GitHub repository, for instance one in Anthropic's open-source repository at github.com/anthropics/skills. `ant apply` downloads the directory and uploads it. The reference stays on the commit it resolved to until a run with `--upgrade`. For a private repository, set `GITHUB_TOKEN`.